The **Channel instructions** field for a Slack channel exists in two places in Claude Tag: on the channel's Configure page, reached from the **Configure** link in Claude's channel replies, and on the channel's page in Claude Tag admin settings at `claude.ai/admin-settings/claude-tag`. Both write the same instructions. An edit saved in one place is visible in the other, so a channel has one set of channel instructions rather than two competing copies.